**Q: How do I quickly tell, in the browser, whether my Zoom Meeting SDK Web page is set up for the features that need SharedArrayBuffer?**

Open the browser DevTools console and evaluate one property:

```js
window.crossOriginIsolated
```

According to the debug checklist in the "Web: SharedArrayBuffer and Gallery View" reference of the partner-built Zoom plugin for Claude, this should be `true` for SAB-dependent features, where SAB is short for SharedArrayBuffer. The property reports whether the page is cross-origin isolated. If it is not `true`, move to the other item on the checklist and verify that the required headers are present on all relevant responses: HTML, JS and WASM. The reference identifies those as the COOP/COEP headers.